**Q: I'm new to this, so correct me if I'm off. I think the xTiles plugin for Claude has tools for workflows and even one for a user's timezone?**

You have it right on both counts. The xTiles listing in the Claude marketplace shows two workflow tools, `xtiles_list_workflows` and `xtiles_get_workflow`. It also shows three user tools: `xtiles_get_current_user`, `xtiles_get_user_timezone` and `xtiles_search_users`. The timezone tool that you had in mind is `xtiles_get_user_timezone`. All five names use the verbs list, get or search, and none of the listed workflow or user tools has create, update or delete in its name. They belong to the plugin's set of 24 tools, alongside those for projects, views, tiles, planners, tasks, collections and page layouts.